**Briefing: Cresta and Conductor**

Cresta is a customer experience (CX) company whose agent-building product, Conductor, was profiled by Anthropic on October 5, 2026. The article belongs to the series "How startups build with Claude," which looks at the decisions behind AI products. It describes Conductor as an agent that helps developers build and improve other agents, built on the Claude Agent SDK.

*The company.* According to the profile, Cresta was founded in 2017 and its CEO was Ping Wu. It had raised $270M+ and reached $100M+ in ARR (annual recurring revenue). United Airlines, CVS Health, and Marriott were named among the organizations it serves.

*The platform.* Cresta's platform does three jobs. It powers AI agents that handle customer conversations on their own. It gives real-time guidance to the human agents who work alongside those AI agents. It also surfaces conversation intelligence that shows the business where to improve.

*The product.* Conductor is a natural language agent builder. A user describes the agent they want, and Conductor guides the work from a grounded blueprint through implementation, evaluation, and optimization. Its purpose is to help teams turn complex business context into production-ready agents.

*The reported result.* Cresta reported that Conductor cut initial deployment time roughly in half. The figure is Cresta's own, it covers early use cases across Cresta and its partners, and it refers to the initial deployment.